Tool use, a Claude API feature, left beta on May 30, 2024. The change applied across three platforms: the Claude API, Amazon Bedrock, and Vertex AI. From that date, tool use requires no beta header, so a developer making a request with tools does not have to add one to enable the feature.